Two pages is the specified length of the write-up that a scientist should receive after finishing the research ideation process in Anthropic's Bio-Research plugin. Once the discovery questions, ideation prompts, trap checks, literature review and refinement are done, the Intuition Pumps workflow of the plugin's scientific-problem-selection skill directs Claude to produce this closing output, which it names the Problem Ideation Document.